Two students in a distributed systems course disagree over a term. One says a protocol needs no memory if its messages are small; the other says the test is whether a single message makes sense on its own. Their assignment concerns the Model Context Protocol (MCP).

The second student matches the definition in SEP-2575, "Make MCP Stateless", created on 2025-06-18. It describes a truly stateless protocol as one in which every request is self-contained and can be understood in isolation. The SEP gives three reasons for wanting this: inherent simplicity, scalability and reliability. To apply the test, the students can take one MCP request and ask whether a server that saw nothing earlier could understand it. SEP-2575 is a Final historical record, and the current specification holds the authoritative requirements.